**Preparing workers for agents that use memory**

Before running agents that rely on stored memory against your own Claude Managed Agents server, get the workers ready. Follow the setup that self-hosted sandboxes require for the same feature. The step is necessary because, on a self-hosted server, the workers you operate are what carry out the syncing of memory stores.